**How to export files for the tax-season-organizer skill when a connector is unavailable**

The tax-season-organizer skill, part of Anthropic's small-business plugin, normally pulls figures through connectors, which link Claude to tools such as QuickBooks, Xero, PayPal and Stripe. The skill's connector query guide also defines a Desktop / CSV fallback. If any connector is unavailable, the skill tells Claude to ask the user for three exports: a profit and loss report (P&L) from the ledger as CSV, a transaction history from PayPal, and a payout report from Stripe.

**Step 1: Export the P&L from the ledger.** The menu path depends on the accounting product.
- In QuickBooks, the path is Reports → Profit & Loss → Export.
- In Xero, the path is Reports → Profit and Loss → Export.
- In Zoho Books, the path is Reports → Profit and Loss → Export, the same as in Xero.

**Step 2: Download the PayPal history.** Open Activity, choose Download, and pick CSV. Written as a path, that is Activity → Download → CSV.

**Step 3: Export the Stripe payout report.** Follow Dashboard → Payouts → Export.

Once the files are saved, the user uploads them and Claude reads them in place of the live connector data. Both of the skill's modes, the quarterly estimate and the year-end contractor path, concern US federal tax. The plugin states that it does not provide tax advice, and that its outputs should be reviewed by the user and, where appropriate, a qualified professional before use.